A freelance developer named Kofi built a dashboard for a car dealership. It makes two kinds of request to the phone system: one for the list of calls and one for a single call picked by its identifier. He needs the new addresses for both.

The Zoom Phone API migration map, kept in the phone skill of the Zoom plugin (a partner-built Claude plugin in the anthropics/knowledge-work-plugins repository), pairs each legacy endpoint with its replacement:

```
GET /phone/call_logs             -> GET /phone/call_history
GET /phone/call_logs/{callLogId} -> GET /phone/call_history/{call_history_uuid}
```

For the list request, `call_logs` becomes `call_history`. For the single-record request, the path parameter changes as well, from `callLogId` to `call_history_uuid`, so Kofi has to supply that identifier instead. The same migration notes put full deprecation of the legacy Call Logs API (v1) at April 2026.